The operations desk at a ferry operator asks for a command-line tool: paste a Slack workspace ID and channel ID, and Claude's behavior in that channel changes. The Claude Tag API, which manages Claude's Slack settings and is in beta for Claude Enterprise organizations, handles this with a lookup followed by an update. The lookup is needed because updates address a channel by its `slch_` ID.

```python
client = anthropic.Anthropic()

page = client.beta.organization.claude_tag.slack_channels.list(
    slack_workspace_id="T01ABCD2EFG",
    slack_channel_id="C05HJKL6MNP",
)

for found in page.data:
    channel = client.beta.organization.claude_tag.slack_channels.update(
        found.id,
        settings={"enabled": False},
    )
```

This Python example turns Claude off. The tool should store the `slch_` ID from `page.data` and put only the settings being changed into `settings`, since the others keep their values. It needs an Enterprise Admin API key in `ANTHROPIC_API_KEY`.